**Expiration of Claude usage credits**

Usage credits, which Pro, Max, and Ultra subscribers buy to keep using Claude past their plan's included limits, expire or not according to their purchase date. Generally, credits purchased on or after December 7, 2026 expire 12 months after purchase. Those purchased before December 7, 2026 don't expire. Expiration dates differ in certain jurisdictions, and the Consumer Credit Terms give more information. Unused credits are removed from the balance when they expire.